**Troubleshooting: a service rejects the agent's vault credential**

*Applies to:* `environment_variable` credentials in Claude Managed Agents vaults (beta). These credentials place an opaque placeholder in the sandbox, and the real secret is substituted when the request leaves it.

**Symptom.** During a session, a third-party service returns an authentication error, yet the session carries on. Continuing is expected: an invalid credential produces an emitted error that does not block the session. It also may be the first sign of a bad value, since nothing validates a credential before session runtime.

**Check 1: did the service receive the placeholder itself?** Two causes explain a literal placeholder string at the destination. Either the request part holding it is switched off in `injection_location`, the object whose `header` and `body` booleans select where substitution occurs, or the host is missing from the credential's `networking.allowed_hosts`. Disabled locations pass the placeholder through untouched. Inspect both settings, because they work independently: one scopes request parts and the other scopes hosts.

**Check 2: was the credential made in the Claude Console?** Console-created credentials enable only header injection. A client that carries the secret in the body, as a form-encoded token request does, sends the placeholder and gets the service's own authentication error back. Enable body injection in the Console form at creation, or update the credential with `{"injection_location": {"body": true}}`.

**Check 3: does the client process the secret locally?** Code in the sandbox handles only the placeholder. A client that checks the key's format at startup might refuse it, and one that derives a signature from it, as with AWS SigV4, yields an invalid signature.